**The Helm side of the sandbox API move, for chart maintainers**

If you own the Helm releases for self-hosted Claude Managed Agents on GKE, your part in moving sandboxes from Agent Sandbox `v1alpha1` to `v1beta1` centers on the sandbox chart, which runs the dispatcher and the sandbox pods.

Check your tooling first. Helm 3 works, and Helm 4 works from 4.1.1 onward. You also need cluster administrator rights, a server that is already on the latest release, and the matching release archive with its images pushed. Disable Argo CD or any similar automated sync, and leave it disabled until its source carries your edits.

A pending release upgrade changes your usual routine on GKE 1.36.3-gke.1767000 or later. There you upgrade the server chart, and then the migration path for your GKE version takes the place of the sandbox chart's `helm upgrade` in the upgrade guide.

Once GKE serves both APIs, open each environment's sandbox values file, `cma-values.yaml`. Delete `gke.sandboxAPIVersion` if it is present, and confirm that any `image.tag` or `image.references` agrees with the release that your server runs.

Then switch the environment, working from the top directory of the server's release archive and substituting the environment's namespace, Helm release, values files and `--set` options:

```bash
kubectl -n cma delete sandboxwarmpools --all
helm upgrade cma kubernetes/chart --namespace cma -f cma-values.yaml --wait
kubectl -n cma rollout restart deployment
```

These commands clear the warm pools, upgrade the chart, and restart the dispatcher along with any egress gateway. Go no further until the upgrade succeeds. One failure has a set remedy: when a conflict on `.spec.replicas` is the only error, run the whole step again with `--force-conflicts` on the `helm upgrade` command.